**Q: My scheduled reviewer's summary line says `denials=3`. I assume my permissions are broken and the run failed. What did I misconfigure?**

Probably nothing. In the Claude Cookbook's scheduled repository reviewer recipe (Python Claude Agent SDK), a non-zero `denials` count is the read confinement doing its job and does not mean that the run failed. The recipe registers a `PreToolUse` hook, a check that runs before a tool call, on `Read|Grep|Glob`. That hook denies root-anchored Read attempts such as `/app/config.py`, and the agent then retries with paths inside the repository.

Whether a run shows any denials depends on which paths and patterns the agent tries first. The recipe's own recorded cold run had `denials=3` together with `subtype=success`. Look at `subtype` and the `VERDICT:` line to see how the run ended.